**Why an MCP server does not wait on an external interaction**

A payment or a third-party authorization may run for minutes or longer, and a user who walks away can leave it unfinished permanently. Interactions like these are asynchronous by nature, so the server is not made to block until they end. SEP-1036, the Model Context Protocol proposal created 2025-07-22, deliberately designed URL mode elicitation as a "disconnected" flow for this reason. The SEP documents the design as accepted, and protocol changes made after finalization are not reflected in it.